An online store generates product spec sheets as JSON. The developer measured the typical result, set the output cap slightly above it, and sees some Claude Sonnet 5.6 responses stop with `stop_reason: "max_tokens"` even though the visible JSON would have fit.

Sizing by visible output is too tight for this model. With structured outputs or strict tool use on Claude Sonnet 5.6, a response can use more output tokens than it returns. Thinking also counts toward `max_tokens`.

The guideline for the Claude API is to allow about twice the expected output, with thinking included in the estimate. If the store expects around 3,000 tokens for thinking and JSON combined, `max_tokens` should be about 6,000. The parameter is named `maxTokens` in the Java and PHP SDKs and `MaxTokens` in the C# and Go SDKs.